**Worked example: planning a differentiated fractions lesson in Claude for Teachers**

A fourth-grade teacher with an individual Claude for Teachers account wants one fractions lesson at several levels of difficulty.

**Anchoring the lesson.** She asks Claude to tie the lesson to her state's standard. The Learning Commons connector, which is included, gives Claude academic standards in all 50 US states along with curriculum context. It also provides the prerequisite skills beneath each standard, which is useful for students who need earlier material first.

**Building the versions.** Claude for Teachers includes teaching skills for lesson planning and differentiation, grounded in learning science, and these fit the task. Her plan has Pro-level features, including Claude Code and Claude Cowork, plus education connectors from partners such as MagicSchool, TeachFX and Canva for Education.

**Describing the class.** She considers pasting in names and quiz scores. Claude for Teachers has a setting for processing student data that is configured for FERPA, the US student-records privacy law. However, her school's or district's policies, not Anthropic, determine whether and how identifiable student information may be used. A teacher on an individual account who hasn't received school or district authorization to make that decision should leave such information out. She has no authorization, so she describes the groups in general terms with no identifiable details.

**Keeping the result.** She owns the lesson Claude produces, since educators own their outputs and keep all rights to their inputs. Anthropic doesn't train its models on either. Having created the account, she is the "Controller" of the data she submitted and may access or delete it at any time.